An approved plan in the classic Claude in Chrome side panel, used in "Manually approve" mode, sets the boundaries within which Claude acts independently. Claude uses only the websites listed in the plan, and any request to access another site needs manual approval. It will not deviate from the stated plan without requesting permission first. Sensitive actions, such as downloading a file or entering sensitive information into a page, still prompt a check with the user.